Members would hear about one decision twice if an internal tool announces the outcome of a spend limit increase request while Anthropic sends its default email as well. The default applies to approvals and denials alike in the Spend Limits API for Claude Enterprise. To leave the message to your own tool, pass `suppress_notification=True` to the Python SDK's `approve` or `deny` method, using an Enterprise Admin API key with the `write:spend_limits` scope.

```python
import anthropic

client = anthropic.Anthropic()

client.beta.organization.spend_limits.increase_requests.approve(
    "slir_01AbCdEfGhIjKlMnOpQrSt", amount="75000", suppress_notification=True
)
```